**I put my ticketing service behind an AgentCore Gateway. The tool is called `search_tickets` in my code. Is that the name the agent config uses?**

No, the gateway adds a prefix. In Claude Managed Agents on Amazon Bedrock (beta), agents get their MCP tools through Amazon Bedrock AgentCore Gateway. Whatever you place behind the gateway, such as an AWS Lambda function or your own MCP server, is called a target, and its tools are named this way:

```
<target>___<tool>
```

The separator is three underscores. If your target is named `tickets`, your tool becomes:

```
tickets___search_tickets
```

Use that full name in the MCP toolset's `configs` entries, which hold per-tool settings. Confirm it against the gateway's tool list, since an entry applies only with the exact name.